Getting rid of a Claude Tag Bundle altogether is different from detaching it from a Slack channel or workspace. Detaching a Bundle, which is a named set of access for Claude, can be done with the beta Claude Tag API available to Claude Enterprise organizations only. Deleting the Bundle itself happens in just one place, claude.ai, where organization owners and Claude Tag admins can do it. Those same two roles can also create Bundles in claude.ai.